Nobody at a genealogy society remembers exactly which scanned parish registers and family letters have been sent to Claude over the past year. The society's webmaster, who maintains its Ruby tools, is asked for a complete inventory.

The answer is `client.files.list`, the method of the Claude Files API that enumerates stored files in the Anthropic Ruby SDK. It is used together with `auto_paging_each`, which steps through the listed files so the webmaster does not have to write paging logic by hand. For any entry that needs a closer look, `client.files.retrieve_metadata` is on the same object, and `client.files.delete` can clear out duplicates once they turn up. The inventory script sends no beta header, because the Files API is out of beta, but it does need version 1.64.0 or later of the Ruby SDK.